**"How is the run going?"**

A user who asks this midway through a `/claude-api hillclimb` round should get a one-line answer drawn from the runner's own reporting, with no narration added. Even with the eval of the Claude-powered app running in the background, a recent status is available, because the scaffold's runner prints `k/N done ... ~Ns left` at 30-second intervals. The file that mirrors this line for a given round is `vN/progress.txt`.